The Admin API offers a scripted route for the Claude side of setting up customer-managed encryption keys (CMEK) on Claude Platform. Once an AWS KMS key exists, it has to be added in Claude and attached to a workspace. Those tasks can be performed through the Admin API as an alternative to working through the **Encryption keys** settings in the Claude Console.